`customer-inquiry-intake` is step 1 of Chain 1, RFQ to quote, in the Claude for Manufacturing plugin. An RFQ is a customer asking what a job would cost and when it could be delivered, and this skill reads it into an intake form. From there the chain continues to the `data-consolidate` skill and then to the `quote-build` skill. The metric attached to `customer-inquiry-intake` is quote turnaround.